Within Troubleshooting structured outputs for the Claude API, "The JSON is cut off" includes notes that cover only models later than Claude 5.5. There are three: the note on leaving room for twice the output, the note on output that the response doesn't return, and the note on stopping before the limit. None of the three describes Claude Mythos Preview or a model with a version number of 5.5 or lower, such as Claude Fable 5.